**Is `scan_unavailable` just another failed scan?**

*My script treats every `errored` content scan on a Claude Enterprise plugin version as blocked. Is that safe?*

One case differs. While content scanning is on, `status` `errored` with any other `reason` withholds the plugin from members, and a request to serve the version returns `400 scan_failed`. When the `reason` is `scan_unavailable`, the Plugins API response doesn't reveal whether the scan withholds the plugin.

Asking to serve such a version with `POST /v1/organizations/plugins/{plugin_id}` makes the API check the scan again, and that result determines what you get back. A `503` means the result is still unavailable. A `400 scan_failed` means the scan could not run. Give this `reason` its own branch in your script.